**When to retry in Claude Desktop after checking trusted SSH keys**

Retrying a refused SSH connection in Claude Desktop is the right move once each key that `ssh` already trusts has passed its check, including any jump host's key. Passing means that the fingerprint equals the one belonging to that machine. If the retry ends in another host key refusal, collect Desktop's logs. The fingerprints to compare come from rerunning your terminal `ssh` command with `-v -S none` added, without entering a password.